"The new model catches fewer bugs," reads the incident note at a podcast-hosting company. Its code-review harness, the prompt and scripts wrapped around the model, was tuned for an earlier Claude model and has just been pointed at Claude Opus 4.8. Recall, the share of real bugs that get reported, has dropped, and someone proposes rolling back.

Check the harness first, because this pattern is likely a harness effect and not a capability regression. The company's prompt still contains a line like this:

```text
Be conservative. Don't nitpick. Only report high-severity issues.
```

Claude Opus 4.8 might follow such wording more faithfully than earlier models did. It can examine the code just as thoroughly, identify a bug, decide that the bug falls under the stated bar, and leave it out. Removing those phrases, or asking for every finding, addresses the likely cause.